`<is_correct>` is the tag that holds the judge's verdict in the end-to-end evaluation of the Claude Cookbook guide "Retrieval augmented generation", published July 2, 2024. In the recorded run, Claude 3.5 Sonnet served as the judge and compared a Generated Answer, produced by the RAG pipeline, with a Correct Answer used as the reference. Its reply placed an `<explanation>` and an `<is_correct>` value of true or false inside `<content>` tags. A shortened example:

```xml
<content>
<explanation>The Generated Answer is correct. ...</explanation>
<is_correct>true</is_correct>
</content>
```